Active Tunnels API keys get revoked by an Owner in several kinds of leak on a Claude Enterprise research preview MCP tunnel whose page says "Use connect tokens for this tunnel" or shows a **Beta token**. The trigger is a possible exposure of a Tunnels API key, a cluster, a host or an Owner's account. Each active key is revoked, not only one that is suspected. The Owner does this on the **Tunnels** page with **Manage keys** under **Tunnels API**, then follows the remaining cases that apply.